**Our company only has Claude Platform organizations under its parent. Can we still create a Compliance API key that reads across all of them in centralized management?**

No, that setup doesn't meet the condition. Claude's centralized management console, which Anthropic released in beta on November 5, 2026, lets admins create Compliance API keys that can read data across organizations, but only if the parent organization includes at least one Claude Enterprise organization. The parent organization is the entity representing a company across its Claude Enterprise and Claude Platform organizations. A single Claude Enterprise organization under the parent is enough to satisfy the requirement, while a parent made up solely of Claude Platform organizations does not satisfy it.